**Zoom error codes 124, 1001 and 3000**

Code `124`, paired with HTTP 400 in the Zoom plugin's table of Zoom REST API error codes, means an invalid parameter: the type or value is wrong, and parameters should be validated against the API docs. Code `1001`, with HTTP 404, means the user does not exist, owing to an invalid userId or wrong usage of the `me` keyword. Code `3000`, also HTTP 404, means webinar info cannot be accessed, so the webinarId and scopes should be checked. The partner-built plugin is in Anthropic's knowledge-work-plugins repository.